An office technology manager at a construction company has a configuration file that passed validation and wants to push Claude to everyone's Excel and email this afternoon. A colleague asks whether anyone has seen the model actually reply.

The `claude-for-msft-365-install` setup wizard makes this check in Step 6, before deployment. It confirms that at least one of Claude Sonnet 4.5 or Claude Opus 4.5 (or newer) answers. For Outlook, the model must be Claude Opus 4.7 or Claude Sonnet 5 (or newer), so the checks run against one of those instead.

The step exists because a Claude Office add-in manifest that points at an unenabled model deploys fine and then fails silently at the first user message. The wizard holds until the evidence matching the path arrives: a 200 from a gateway, a confirmed "Enabled" on Vertex, or a Bedrock test prompt that still answers 15 minutes after the first.